`/employment-legal:investigation-memo`, a skill in Anthropic's Employment Counsel plugin, gives Claude a different instruction for each of its two cases. On a first draft of the privileged investigation memo, Claude is to warn if high-priority sources are still open on the checklist. On an update to an existing memo, Claude is to show what changed before rewriting.